**MCP authorization: purpose and scope**

Model Context Protocol (MCP) authorization is a capability provided at the transport level. It enables an MCP client to send requests to a restricted MCP server while acting for a resource owner, the party on whose behalf the request is made. Version 2026-07-28 of the MCP authorization specification defines how this authorization flow works for HTTP-based transports. Support for authorization is optional in MCP implementations.